A plant manager who says "our shifts changed," "we added a plant," "update our labour rate" or "change our margin" is asking to revise a plant's setup. Someone who says "set us up," "get started," "configure the plugin," "here are our documents," "which of our systems can you reach" or "reconfigure" is starting or redoing it. In the Claude for Manufacturing plugin, all of these requests, along with any first session, are routed to the same skill, `onboarding`.